**Knowing why a response ended**

An engineer at a news agency checks whether a generated draft is complete by testing if it ends with a full stop. The check passes on cut-off drafts and fails on finished lists.

The Claude Messages API states the cause directly. Each response has a `stop_reason` field giving the reason the response stopped, with eight possible values:

- `end_turn`
- `max_tokens`
- `stop_sequence`
- `tool_use`
- `pause_turn`
- `refusal`
- `model_context_window_exceeded`
- `schema_enforcement_failed`

She can replace the punctuation test with a branch on this field. For example, `end_turn` marks a natural stopping point, while `max_tokens` means the response reached her `max_tokens` limit or the model's maximum. The field is null only in the `message_start` event of a streaming response, so streaming code should not read a reason from that first event. The `message_delta` event carries `stop_reason` in its `delta`.